For a sustainability report or an environmental presentation, Anthropic's theme-factory skill includes a theme whose file names those uses as among its best fits. The same file also recommends it for outdoor brands, for wellness content and for organic products. The theme in question is Forest Canopy, a natural, grounded design built on earth tones, found in the anthropics/skills repository on GitHub.